**My `protocol_complete.md` from the clinical-trial-protocol skill came out at roughly 1MB and 9,000 lines. That's normal, isn't it?**

Yes, both figures sit inside the ranges that the skill expects. The Step 5 quality checks of the clinical-trial-protocol skill, in the anthropics/healthcare GitHub repository, treat a file size of 500KB-2MB as typical for the concatenated protocol and a line count of about 5,000-15,000 lines as appropriate. Step 5 looks at file size and line count to ensure that all content from the three section files was included. Size is only part of the checklist, which also requires that all 12 section headers are present and that nothing is truncated or missing.